"Allow sign-in from the Claude add-in" is the switch on the Office Agents page of the Enterprise Admin Console that lets members sign in to the organization from Claude for Excel, PowerPoint, Word, and Outlook. It's off by default. To turn sign-in off after enabling it, an admin turns off the switch and selects "Save changes". Members then see the message "Claude isn't available for your organization here".